Not every Claude API workload gains from caching. Consider a batch of unrelated one-off prompts whose opening 1K tokens are never the same twice. Nothing at the front repeats, so there is no prefix to reuse, and any entry written goes unread. Marking those requests pays the premium charged for cache writes with no reads to offset it. The right setting for this traffic is no caching at all, meaning that the `cache_control` breakpoint marker is omitted.